**After switching our document-scanning pipeline to Claude Opus 4.7, image token usage jumped. We never enabled anything. Why?**

High-resolution image input is the likely reason. Claude Opus 4.7 introduced it on April 16, 2026, raising the maximum image resolution from 1,568 to 2,576 pixels on the long edge. Support is automatic and needs no beta header, so there was nothing for you to enable.

The trade-off is token use: on Claude Opus 4.7, images might use up to approximately 3x more image tokens than on prior models. In return, the higher limit was meant to improve performance on computer use, screenshot understanding, and document analysis, and your pipeline falls under the last of those. Account for the possible increase when you estimate token usage for image-heavy requests.